**Q: Reading a review memo from the dpa-review skill, how would I tell whether it actually looked at federal sector-specific law or just skipped that step?**

The skill, part of the privacy-legal plugin in Anthropic's claude-for-legal repository, asks Claude to leave a visible trace either way. When a federal sectoral regime such as GLBA or HIPAA applies to the Data Processing Agreement, Claude is told to research the currently operative provision, cite it, and flag sectoral gaps in the deal-breakers list alongside GDPR and state-privacy gaps. When none applies, the instruction is to say so explicitly with this line:

> "no federally-regulated data categories identified; sectoral overlay n/a"

That note exists so the reviewing attorney sees that the check happened and doesn't have to wonder whether it was skipped.